Upbound is a plugin listed in the Claude marketplace. It supplies Claude with skills for working with the Upbound Platform, and its listing names five areas that those skills cover: control planes, spaces, realms, packages, and fleet-wide resource queries. The listing page carries an "Add to Claude" link and a "What's included" list of the plugin's contents.